Mei's translation service depends on one Claude model. She wants her Terraform configuration to find the caps for that model alone, and she wonders whether she has to type its full name.

Either form of the name works. In the Anthropic Terraform provider, which is in public beta, the `anthropic_rate_limits` data source takes an optional string argument, `model`, that filters to the single entry containing that model. It accepts full model names and aliases.

```hcl
variable "model" {
  type = string
}

data "anthropic_rate_limits" "translation" {
  model = var.model
}
```

There are two ways for the lookup to fail, and both return 404: the model is not found, or the model has no rate limits for her organization. If Mei sees a 404, she should check the spelling first, knowing that a correct name can still produce it in the second case.